The MCP host check in Claude Managed Agents (beta) applies to `limited` environments that have `allow_mcp_servers` off. It compares each MCP server's host against `allowed_hosts` and rejects the request when a host isn't listed. The check runs at two moments: when a session is created, and when a session update changes `mcp_servers` (`mcpServers` in Java and PHP, `McpServers` in C#, `MCPServers` in Go).